Amazon Bedrock Model Distillation automates the process of transferring knowledge from Claude 3.5 Sonnet to Claude 3 Haiku, according to Anthropic's announcement of December 3, 2024. It does so in three steps. First it generates synthetic training data from Claude 3.5 Sonnet, then it trains and evaluates Claude 3 Haiku, and finally it hosts the distilled model for inference. Anthropic contrasted this with traditional fine-tuning, which requires developers to manually craft training examples and continuously adjust parameters.